Whenever the translation assistant at a board-game publisher needs a wording change, someone digs out a scratch Go script, tweaks it and runs it by hand. Teammates cannot review those edits the way they review other code.

For Claude Managed Agents, Anthropic recommends defining agents (the persistent objects carrying model, system prompt and tools) and environments as files in version control, then syncing them with the CLI command `ant apply`. That replaces the scratch script with files that have a history.

The work divides in two. The CLI owns the control plane, meaning the creation and updating of agents and environments. The application owns the data plane, meaning sessions, the individual runs started with the stored agent ID. The publisher's Go service therefore keeps the ID and passes it to `client.Beta.Sessions.New` for each rulebook. Creating agents in Go code remains available for cases that must be provisioned programmatically.